**Comparison: ribosome stalling and BLAST**

The Optimization Function Selection skill in Anthropic's bio-research plugin judges each project type on its own pair of axes, and it holds that scoring well on one axis is enough. Two of its examples show this for different frameworks.

| | Ribosome stalling | BLAST |
|---|---|---|
| Framework | Basic science | Technology development |
| X-axis | Generality: HIGH, since translation is universal | Widely used: VERY HIGH, by virtually all molecular biologists |
| Y-axis | Learning: MEDIUM, the mechanism of one quality control system | Critical: LOW-MEDIUM, helpful but rarely essential |
| Skill's assessment | High generality alone gives substantial impact | Extreme breadth of use gives enormous cumulative impact |
| Suggested framing | "Updates our understanding of translation quality control" | "Enables rapid sequence comparison across all biological databases" |

The two frameworks also call for different language. Within the first 2 slides of a talk, a basic science project uses the frame "The goal of this work is to understand [fundamental process X] in [general system Y]". A technology project uses "We're developing a technology that will enable [critical experiment X] for [community Y]". The skill's third frame, for application work, is "This invention addresses [problem X] affecting [N] people".

In a paper's abstract the framework is signaled implicitly, by the words chosen. Basic science draws on "reveals," "demonstrates" and "shows that", while technology draws on "enables," "provides" and "makes it possible to". The BLAST framing begins with a word from that technology list. Application papers have their own set: "solves," "addresses" and "improves."